**Keeping a stranger's project settings out of a `claude -p` run**

Suppose you want Claude Code to work on a repository someone else wrote while ignoring both that project's settings files and the MCP servers in its `.mcp.json`. The way to get this is to leave project settings out of the sources Claude Code loads. SDK users do so by omitting project settings from `settingSources`. On the command line, add the `--setting-sources` flag with the value `user` to the `claude -p` command.